For years Tomasz has logged in to his employer's Linux servers with PuTTY, and his only key is a `.ppk` file. He wants Claude Desktop on his Windows PC to work on one of those servers, and a colleague says that he must convert the key by hand first.

He often doesn't have to. The OpenSSH program `ssh` doesn't read `.ppk` files, but when a connection's identity file in the app is a `.ppk` file, Claude Desktop 18.35363.0 or later gives `ssh` a copy in OpenSSH format. Tomasz selects the `.ppk` file as the identity file of his SSH remote session's connection.

No copy is made if the file keeps the host on Claude Desktop's built-in SSH client. Manual export is still needed on earlier versions, when only `~/.ssh/config` names the file, and for passphrase-less keys in certain locations, such as a network share.